**Where Fine-Grained Tool Streaming Runs**

Fine-grained tool streaming is a Claude Platform feature that sends a tool's input to the client while Claude is still generating it, with no server-side buffering or JSON validation. A developer turns it on by setting `eager_input_streaming` to `true` on a user-defined tool and streaming the request. Three questions determine where it can be used: which API carries it, which models support it, and which platforms offer it.

The API is the Messages API, where the feature's status is Available. Model support is listed as "All models", so the choice of Claude model does not decide whether the feature can be used.

Seven platforms offer fine-grained tool streaming through the Messages API. The Claude API and Microsoft Foundry each account for one. Amazon's cloud accounts for three, namely Amazon Bedrock, Amazon Bedrock (bedrock-runtime), and Claude Platform on AWS. Google Cloud accounts for the last two, because Claude Models on Google Cloud comes in an Anthropic managed variant and a Google managed variant, and both are covered.

Some names in that list look like duplicates but are separate entries. Amazon Bedrock (bedrock-runtime) is listed apart from Amazon Bedrock, and each of the Google Cloud variants has its own listing. A team checking support should match the exact name of the offering it uses, and for this feature all seven names carry the same answer: Messages API, Available, all models.